Three teams at a logistics firm use three different Model Context Protocol (MCP) clients, and their platform administrator, Grace, wants to know which ones can sign in as an application with no person clicking "approve". So far she has been installing each client, trying it by hand and recording the outcome in a spreadsheet.

The capability she is testing for is the MCP OAuth Client Credentials extension, identified as `io.modelcontextprotocol/oauth-client-credentials`. It lets a client authenticate with a client ID and secret or with a signed JWT assertion. The MCP client matrix already tracks what Grace wants: it shows the current implementation status of this extension across MCP clients.

She should consult the matrix for each of the three clients, since support differs among them. A client that implements the extension still needs it turned on, because MCP extensions are opt-in and never active by default.